**Reviewing and publishing a financials extraction session**

Opening a financials extraction session, reviewing it and publishing it is a task that the Carta Investors plugin for Claude handles through the review route of its `carta-portco-financials-and-kpis` skill. A user who wants a deterministic way into that route has a dedicated command for it:

```
/portco-financials-and-kpis-review
```